**Worked example: one afternoon of onboarding to Claude Platform on AWS**

Priya is setting up Claude Platform on AWS so that her team can call Claude through its AWS account. In the AWS Console she accepts the terms and clicks **Continue**. A banner appears: "Sign-up failed: Failed to enable OutboundWebIdentityFederation". On a first submit the remedy is to click **Continue** again, since the IAM enablement may lag a moment. Her second attempt goes through.

For the next few minutes the page displays **Sign-up in progress** with no progress bar, which is normal while AWS provisions the account. She later follows the emailed setup link and lands on "Signed in as a different account". Clicking **Log out and continue** reauthenticates her with the address she entered.

With setup finished, she creates a workspace from the AWS Console. A workspace is tied to a single AWS region, and hers is in `us-west-2`. She copies its ID from the **Workspaces** section of the service page, though the Claude Console lists it too. While she signs in to the Claude Console, "Not found" shows briefly during the redirect, and she dismisses it.

Before calling the API she runs through the prerequisites: a subscribed and active AWS account, a configured AWS CLI, outbound web identity federation enabled, the workspace ID, and IAM permissions. Her role holds `aws-external-anthropic:CreateInference` on the workspace, yet the first call fails with a 403 `permission_error` naming `sts:TagGetWebIdentityToken`. She grants both that action and `sts:GetWebIdentityToken` to the principal named in the message, and the retry succeeds.

The Usage page is still blank at that point. She waits, because usage data can need a few minutes to appear in the Claude Console.